**The base URL built by `AnthropicGoogleCloud`**

`AnthropicGoogleCloud`, the Anthropic Python SDK client for Claude Models on Google Cloud (Anthropic managed), builds its base URL from your project, location and workspace ID. The result has this shape:

```text
https://claude.googleapis.com/v1/projects/{project}/locations/global/workspaces/{workspace}/invoke
```

The `{project}` segment holds the Google Cloud project and `{workspace}` holds the workspace ID, which starts with `wrkspc_`. This URL is used in place of the Claude API's `https://api.anthropic.com`.